**Total beginner here. When I run `/new-sdk-app`, what kinds of agents can I pick, and do I have to start with something complicated?**

You can start very small. The `/new-sdk-app` command in the agent-sdk-dev plugin, which sets up a Claude Agent SDK application, gives three example agent types when it asks what you're building. A coding agent covers work such as SRE, security review or code review. A business agent covers customer support or content creation. A custom agent is one whose use case you describe yourself.

The next question is about your starting point, again with three options. One is a minimal "Hello World" example, another is a basic agent with common features, and the third is a specific example based on your use case.